Adaeze leads product engineering at a startup. Shipping one feature makes her hop between six tools: read the ticket, open a pull request, check usage, pull user emails, apply new designs and send invitations.

Claude Code can handle these steps once the tools are connected through MCP servers, which use the Model Context Protocol to give Claude Code access to tools, databases and APIs. She can then make requests such as these:

- "Add the feature described in JIRA issue ENG-4521 and create a PR on GitHub."
- "Check Sentry and Statsig to check the usage of the feature described in ENG-4521."
- "Find emails of 10 random users who used feature ENG-4521, based on our PostgreSQL database."
- "Update our standard email template based on the new Figma designs that were posted in Slack."
- "Create Gmail drafts inviting these 10 users to a feedback session about the new feature."

Adaeze should connect only servers she trusts.